Anthropic says that learning to use AI effectively does more than build fluency in AI: it also helps individuals and organizations upskill on virtually any topic. In its August 20, 2026 post on Claude Academy, the company suggested that someone struggling with a dense explanation ask Claude to draw a diagram of it. It added that with Claude as a learning partner, Socratic discussions or interactive explainers are a prompt away.